"Drafting questionnaires from a governed answer bank" is one of the investor relations use cases in Anthropic's guide "The AI investment firm." In it, Claude drafts each answer to a due-diligence questionnaire or request for proposal into the allocator's template. The drafts draw on approved language and prior responses, and every answer cites a source. When a question has no approved answer, Claude routes it to subject-matter experts.